On Amazon EKS or another non-GKE cluster, you may notice a pair of sandbox pods waiting before any new Claude Managed Agents (beta) session has arrived. The `cma-sandboxes` Helm chart keeps them ready on purpose, everywhere except Google Kubernetes Engine (GKE). They form the chart's warm pool, and the count of two is the default value of `sandbox.warmPoolSize`.